A museum's cataloguing helper, written by a volunteer named Rosalind, depends on an external drive. When the drive is unplugged the helper has no useful work left, and she wonders whether it must sit there until the app that started it decides to close it.

It does not have to wait. The helper is a Model Context Protocol (MCP) server on the stdio transport, where the client launches it as a subprocess and reads its messages from `stdout`. Under specification version 2026-07-28, a server MAY initiate shutdown itself. The procedure has two parts: close the output stream to the client, then exit.

This is optional behavior alongside the client-led route, in which the client closes the server's input stream and waits. One thing for Rosalind to plan for is that clients SHOULD restart a server process that exits unexpectedly.